# Onboarding memo: how our services read live agent text

Welcome to the team. Our Python and Java services both show a Claude Managed Agents (beta) reply as it is generated, using event deltas: `event_start` and `event_delta` events that preview an `agent.message` before the complete, buffered version arrives.

You will not find hand-written tracking of the content-block `index` in either service, because each SDK's accumulator helper does that work. You will find a dictionary in the Python code with no Java counterpart. Helpers for Go, Java, Ruby, and C# also key the preview by event `id` (C# and Go spell these names `Index` and `ID`). Python, TypeScript, and PHP leave the map to us.

In Python the helper is `accumulate_managed_agents_event`. Give it the earlier snapshot, then the event, and store what comes back under the event's ID. The surrounding structure looks like this:

```python
previews: dict[str, BetaManagedAgentsAgentMessageEvent] = {}

with client.beta.sessions.events.stream(
    session.id, event_deltas=["agent.message"]
) as stream:
    client.beta.sessions.events.send(
        session.id,
        events=[
            {
                "type": "user.message",
                "content": [{"type": "text", "text": "List the failing tests."}],
            },
        ],
    )
    for event in stream:
        ...  # match event.type here
```

Keep the `send` call inside the `with` block. A connection opened after a model request has started gets no deltas for that in-flight event. The `match` covers five types: `event_start`, `event_delta`, `agent.message`, `span.model_request_end`, and `session.status_idle`.

In multiagent sessions you will also read per-thread streams. Your preview handling carries over, since thread streams accept the same `event_deltas[]` values (`agent.message` and `agent.thinking`) and emit both preview events in an identical shape. Please create a separate accumulator instance for every stream connection that you open.